**Q: I'm new to using AI for school, and "stay in control" sounds vague to me. What am I actually supposed to do when I'm working with it?**

Claude Academy's AI Fluency for Students course makes this concrete through the idea of "the human in the loop," the person who makes the decisions in an AI interaction. According to the course, the role involves three things:

- You decide what to ask.
- You evaluate whether the AI's outputs make sense.
- You bring your values to every interaction.

Suppose you use AI while studying for an exam. You choose the question, you judge whether the explanation you get back holds together, and you weigh whether this use fits what you care about in learning and integrity.